Regional and multi-region endpoints for Claude include a 10 percent premium over global endpoints. The premium applies to Claude 4.5 models and beyond (starting with Claude Sonnet 4.5, Haiku 4.5 and Opus 4.5) on two partner-operated platforms: Amazon Bedrock and Claude Models on Google Cloud (Google managed). Anthropic's first-party Claude API is global by default and has its own data residency options and pricing.